A platform engineer named Ingrid gave her Python maintenance agent the built-in `Edit` and `Bash` tools. She already screens every incoming request with a keyword check, but that check sees only what people type. The action she wants to stop is one the agent chooses later, partway through a run.

This calls for a tool-level guardrail, and in the Claude Agent SDK that means a `PreToolUse` hook, a callback that gates tool calls. It guards what the agent does, which is a different job from guarding what the user sends.

Her keyword check still has its place. Validation of the user's message belongs in a plain function called before `ClaudeSDKClient` starts, or in a `UserPromptSubmit` hook that fires before the prompt reaches Claude. For controlling the agent's tool calls, Ingrid adds the `PreToolUse` hook.